**Q: My understanding is that `speed: "fast"` is a hint, and the API quietly uses normal speed when it can't honor it. So it's safe to keep when upgrading to Claude Opus 5.6, right?**

Not on Claude Opus 5.6. The `speed: "fast"` setting requests fast mode, and if fast mode isn't available for your Claude Opus 5.6 request, the request returns an error. You may be remembering Claude Opus 4.6, which can accept the setting and run at standard speed.

Check where fast mode is available before you change the model ID. Claude Opus 5.6 has it on Claude Models on Google Cloud (Anthropic managed) and on Claude Models on Google Cloud (Google managed). To run at standard speed, remove `speed` from the request.